**Picking a column type for money**

A developer at a multinational shipping line is designing the table that will hold years of Claude Enterprise spending. Her draft casts each amount to a float and labels the column "dollars."

Both choices need changing. The Claude Enterprise Analytics API returns currency amounts as decimal strings counted in cents, so `"41280.000000"` means $412.80 USD. Dollars come from parsing the string as a decimal and dividing by 100. Binary floating-point parsing should be avoided for values that might exceed several million dollars, which a company this large could reach.

In Python:

```python
from decimal import Decimal

def to_dollars(amount: str) -> Decimal:
    return Decimal(amount) / 100

to_dollars("41280.000000") == Decimal("412.80")  # True
```

The string goes straight into `Decimal` without passing through `float`, and the database column uses an exact decimal type.